`high` is the default effort level for Claude Sonnet 5.5 on the Claude API, and the model also accepts `low`, `medium`, `xhigh` and `max`, making five in total. Effort controls how many tokens Claude spends and is set with `output_config.effort` in the Messages API. The level names are calibrated differently than on Claude Sonnet 5, so a given level does not yield the same amount of thinking on both models. Instead of reusing a Claude Sonnet 5 setting, run a fresh effort sweep on your evals.